**Q: Claude Code's auto mode asked me before reading a file outside my project. Can I approve just that one file and keep getting asked about others?**

You can, as of Claude Code 2.1.284. Auto mode, a permission mode in Claude Code, shows a prompt before a read outside the working directories, and that release added an answer to the prompt: "Yes, but ask again next time". Choosing it allows that one read and leaves the prompt in place for later ones. For example, if Claude wants to read a file in a directory outside the ones you are working in, this answer lets the read go ahead, and the next outside read still brings up the question.